A code-review tool routes pull requests to different Claude models by difficulty. One customer will hold its own safety data, so a developer needs to check every model ID in the router.

The feature is Enterprise Frontier Safeguards (EFS), which stores a customer's safety data in a bucket that the vendor or customer holds. Offering EFS to customers is in beta and supports these models:

- Fable: `claude-fable-5-2`, `claude-fable-5-1`, `claude-fable-5`
- Opus: `claude-opus-5-6`, `claude-opus-5-5`, `claude-opus-5`, `claude-opus-4-8`, `claude-opus-4-7`, `claude-opus-4-6`, `claude-opus-4-5-20251101`
- Sonnet: `claude-sonnet-5-6`, `claude-sonnet-5-5`, `claude-sonnet-5`, `claude-sonnet-4-6`
- Haiku: `claude-haiku-5-5`, `claude-haiku-4-5-20251001`

A router that sends hard reviews to `claude-opus-5-5` and quick checks to `claude-haiku-5-5` stays within these sixteen IDs. Two entries carry a date suffix, `claude-opus-4-5-20251101` and `claude-haiku-4-5-20251001`.